**`getWeatherForecastByLocation` and `getAlerts`**

`getWeatherForecastByLocation` and `getAlerts` are the two tools exposed by the Java weather server in the Model Context Protocol (MCP) tutorial. The first accepts a latitude and longitude and returns temperature with its unit, wind speed and direction, and a detailed forecast description. The second accepts a two-letter US state code and returns active alerts, covering event type, affected area, severity, description and safety instructions.

```java
public String getWeatherForecastByLocation(double latitude, double longitude)
public String getAlerts(String state)
```